A system message can do two different jobs in these Claude API features, and the job determines which page applies. When the message travels with a beta header to change effort (the cost-quality setting), the feature is per-message effort, specified at `https://platform.claude.com/docs/en/build-with-claude/effort-per-message.md`. When the goal is to append a system message after the conversation has started, the feature is mid-conversation system messages. That one depends on the model accepting such messages, and `https://platform.claude.com/docs/en/build-with-claude/mid-conversation-system-messages.md` says which models do.